Michael Carpenter, Director of Product at Twilio, warns that there is a temptation to skip steps and jump from "this works interactively" to "let it run autonomously." His view, formed while taking his Claude Code-built Feature Factory from manual approvals to headless operation, is that each intermediate stage teaches you something about how the system fails. That knowledge, he says, is what makes the next stage safe.